A host server that reconnects or restarts in the middle of a fix sees the session's earlier events again, and it must not respond to the same tool call a second time. The Sentry autofix quickstart for Claude Managed Agents guards against that with its `answered` set, and it asks that added event handling be equally safe under replay. The sequence is identical for first connections, reconnections and restarts: open the stream, replay `events.list`, tail. All of it lives in one function, `drive()`.